When a Zoom app asks for additional OAuth scopes and wants the request to include the scopes already granted, it appends this string to its `https://zoom.us/oauth/authorize` URL:

```
&include_granted_scopes&scope={additional_scopes}
```

The placeholder `{additional_scopes}` takes the extra scopes. According to the zoom-oauth skill of the Zoom plugin for Claude, kept in the anthropics/knowledge-work-plugins repository, the part that brings in the earlier grants is the `include_granted_scopes` parameter.